An investment officer at a pension fund is preparing for a trustee meeting. The trustees will ask how the fund's benchmark performed, which companies are in it, what it is exposed to and how it is constructed, and she would like to work through those questions in Claude.

If the benchmark is an MSCI index, the MSCI MCP connector is the relevant tool. Anthropic announced it alongside a FactSet connector as one of two new MCP connectors, which give Claude direct access to institutional data platforms. It brings MSCI's index data into Claude, letting users access MSCI's proprietary index data and gain insights into index performance, exposures, constituents and methodologies. Those four topics match the trustees' questions. The connection is made through the connector directory in Claude's settings, where admins can authorize it.